**Explaining a pause while requests are retried**

Users of Dmitri's report generator complain that it sometimes freezes for a while and then carries on as if nothing happened. He suspects temporary API failures, but his app, built on the Claude Agent SDK for TypeScript, shows only a spinner.

Version 0.2.77 of the SDK added `api_retry` system messages, emitted when transient API errors are being retried. Each message exposes four pieces of information: the attempt count, the max retries, the delay and the error status.

Dmitri can watch for these system messages and replace the spinner with a line such as "retrying, attempt 2", along with the wait time. Logging the error status also tells him which failures caused the pauses. His project has to be on version 0.2.77 or later to receive them.